The body of a Claude Managed Agents (beta) scheduled deployment combines session settings with two scheduling fields. `agent` and `environment_id` are mandatory and take the same shapes as in `sessions.create`. Files, GitHub repositories, memory stores and vaults are optional. `schedule` says when the deployment fires, and `initial_events` holds the events that start each run.

```json
{
  "name": "Nightly triage",
  "agent": "$AGENT_ID",
  "environment_id": "$ENVIRONMENT_ID",
  "initial_events": [
    {"type": "user.message", "content": [{"type": "text", "text": "Triage the open tickets."}]}
  ],
  "schedule": {"type": "cron", "expression": "0 23 * * *", "timezone": "America/New_York"}
}
```